**Comparing token use across effort levels in Claude Code**

*I want to measure what low, default and max effort cost on one prompt. Will `/usage` give me a side-by-side?*

It won't, because `/usage` reports only the session you are in. Assemble the comparison yourself from three fresh sessions, each launched in its own empty folder, starting from an empty folder outside any repo:

```bash
mkdir effort-low && cd effort-low && claude --effort low
cd .. && mkdir effort-default && cd effort-default && claude
cd .. && mkdir effort-max && cd effort-max && claude --effort max
```

In the second session, run `/effort auto` so that it uses the model default. Paste the same prompt into each session. When Claude hands the work back, run `/usage`, write down the session's token total, and run `/exit` before starting the next one.